**I thought `WebFetch(domain:...)` permission rules in Claude Code were totally separate from what sandboxed commands can reach. True?**

They can be connected. The sandbox keeps two domain lists: `sandbox.network.allowedDomains`, which pre-allows outbound traffic from sandboxed commands, and `sandbox.network.deniedDomains`, which blocks it. When your `WebFetch(domain:...)` allow and deny rules apply to the sandbox, Claude Code adds the domains named in those rules to `allowedDomains` and `deniedDomains`.

This addition is conditional: it happens when the rules apply to the sandbox. If a sandboxed command reaches a domain, or is blocked from one, that you never listed under `sandbox.network`, review your `WebFetch(domain:...)` rules as well. A denied domain stays blocked even when an allowed entry also matches it.